**Apify Actors**

Apify Actors are defined in the Claude marketplace listing for the Apify plugin as "serverless cloud programs for web scraping, automation, and data processing." The definition has two parts: the form of the program, which is serverless and runs in the cloud, and three uses. With the Apify plugin, users can run ready-made Actors or build and publish their own.